Reducing latency and optimizing API usage are the goals of prompt caching strategies with the Claude API. A developer who needs those strategies, or who wants Claude to analyze images, process PDFs, generate citations or work in extended thinking mode, can learn each of these in one Claude Academy course, "Building with the Claude API". The course page notes that it is retiring soon.